**Does the initiating-coverage skill do anything to make sure the rating matches the price target?**

It does, through the implied returns check, the last of seven sanity checks in Task 3 (Valuation Analysis) of the initiating-coverage skill in anthropics/financial-services. The check asks what IRR (internal rate of return) results from moving from the current price to the price target over 12 months, then whether that return is consistent with the recommendation rating. In the workflow's illustrative example, a current price of $42.00 and a 12-month target of $59.00 give upside of +40.5%, paired with a BUY / OUTPERFORM rating. The repository states that its agents draft work for professional review and do not make investment recommendations.